**Python SDK: smallest change to cap Claude at one tool call per response?**

I'm calling `claude-opus-5-6` through the Claude API.

**Answer:** Add one `tool_choice` argument. Everything else stays a standard tool use request:

```python
client = Anthropic()

response = client.messages.create(
    model="claude-opus-5-6",
    max_tokens=1024,
    tools=[
        {
            "name": "get_weather",
            "description": "Get the current weather in a given location",
            "input_schema": {
                "type": "object",
                "properties": {"location": {"type": "string"}},
                "required": ["location"],
            },
        }
    ],
    tool_choice={"type": "auto", "disable_parallel_tool_use": True},
    messages=[
        {
            "role": "user",
            "content": "What is the weather in San Francisco and New York?",
        }
    ],
)
print(response.content)
```

Type `auto` with `disable_parallel_tool_use` set to `True` limits `claude-opus-5-6` to at most one tool call in each response, even though this question names two cities. A plain-text answer with no tool call is still possible.